Separating the time a person spends typing from the time Claude Code spends working takes one attribute. Keyboard interactions are labeled `type` = `"user"`, while tool execution and AI responses are labeled `type` = `"cli"`. The typing time covers prompt entry in the terminal, and the processing time covers the main conversation. Both are recorded in the OpenTelemetry metric named `claude_code.active_time.total`.